Marisol owns the roadmap for a grocery delivery app. Ideas from customers and the field team reach her with context missing, or stall before she can decide. Anthropic's December 17, 2026 article "The path to an AI-native SDLC: where and how to start", by Louis Claxton, Reshmi Krishna and Bernard Park, names this as the common Plan stage problem and suggests three levels.

At Crawl, a product owner drafts a PRD with Claude. At Walk, a person asks Claude to draft intent.md, which states what to build, using a governed skill, and the product owner accepts or closes it. At Run, the product organization defines what an intent looks like and distributes that definition as a plugin. Claude drafts intent.md automatically as the owner brings in business context and requirements, and the file is merged into the git feature branch as a source of truth for Claude Code.